Ben administers tools for a customer support group and is about to link the issue tracker to the team's channel. He pictures team leads changing tickets through Claude while new hires only look them up.

With Claude Tag, a team connection (a tool linked to a channel, where Claude acts under its own account) does not vary by who asks. Anyone in the channel can use it at the level of access that Claude's account in that tool is set to. If the account can make changes in the issue tracker, anyone in the channel can ask Claude to update a ticket. If the account can only read, Claude can look tickets up but not change them.

Ben's real decision is the access level of Claude's account in the tracker, chosen with everyone in the channel in mind.